**The fallback retry went through, but I still paid for a cache write. Why?**

*We sent the credit token from the refusal and got a successful response on the Claude API. Shouldn't success mean that the whole cache write was credited?*

A successful retry doesn't prove that. With fallback credit (beta, header `fallback-credit-2026-07-01`), the answer is in `usage.fallback_credit.status`.

If the status is `not_applied`, look at `reason`, which tells you which check failed. Fix that and try again, because a corrected retry can often still redeem the token inside the 5-minute window.

If the status is `redeemed`, the credit did apply, but it has a limit: it covers only the portion that the first model read from its cache. That limit explains why a cache write can still appear.